**Older VS Code dictation stop messages in Claude Code**

`Dictation stopped: no speech recognized for 15 seconds` and `Dictation stopped at its 2-minute limit` were the messages that the Claude Code VS Code extension showed, before v2.1.332, when it ended a voice dictation recording. From v2.1.332, the same two messages read `Dictation stopped: no speech recognized for 60 seconds` and `Dictation stopped at its 10-minute limit`. Voice dictation turns speech into prompt text, and these messages report that the extension stopped the recording, either because it recognized no words or because the recording reached its time limit.